A catalog manager had split her nightly product cleanup into several small scheduled jobs, because one long job always quit partway. Her retailer ran Claude Desktop as a third-party deployment, billed through its own provider.

Claude Desktop v6.28899.2 (2026-11-19) removed the reason for the split. Scheduled Cowork tasks now stopped at 10,000 turns instead of 100, so long tasks could finish.

The higher ceiling came with a cost risk: a task stuck in a loop could use far more tokens on the provider. Her administrator could stop such a task with `inferenceMaxTokensPerWindow` together with `inferenceTokenWindowHours`, which form a token limit over a window of time. Cached tokens don't count toward that limit, so it doesn't reflect everything a looping task uses.